`refuse`, as the value of Claude Desktop's `sshHostSandboxUnavailable` key, makes Claude Code on an SSH host check the sandbox each time it starts for a session. If the sandbox isn't available, Claude Code exits and the session shows the card "A required sandbox isn't available". Sessions that are already running continue until their next start. A resumed session, a scheduled run and a side chat each count as a start.